**`ccr_agent_proxy_credential_` and `ccr_agent_proxy_rule_` events: omitted content**

Events prefixed `ccr_agent_proxy_credential_` cover Claude Tag Bundle credentials, and those prefixed `ccr_agent_proxy_rule_` cover domain entries and the hosts and paths that get a credential. None of these Activity Feed events holds a secret, or the text of a path prefix or path pattern. More is left out if your organization uses a customer-managed encryption key or couldn't be checked for one. The IDs remain, while fields such as `updated_fields`, `hosts`, and `methods` are empty no matter what changed. The Claude Tag API is in beta, for Claude Enterprise organizations only.